Overnight, a researcher named Ingrid leaves Claude Code checking a long simulation with a self-paced `/loop`. In the morning she finds that the loop ended after a turn that did not schedule the next one. Earlier versions had kept going in that situation.

Claude Code 2.1.319 changed this. A self-paced `/loop` now ends when a turn finishes without rescheduling. Previously, Claude Code scheduled a fallback wakeup in that case.

To keep the old behavior, Ingrid sets an environment variable before starting Claude Code:

```bash
CLAUDE_CODE_LOOP_KEEPALIVE=1 claude
```

With `CLAUDE_CODE_LOOP_KEEPALIVE=1`, a turn that finishes without rescheduling leads to a fallback wakeup again. Without it, such a turn is the end of the self-paced loop.